**Editing one Inference hooks header means retyping them all**

Changing a single header in a Claude Enterprise Inference hooks configuration calls for entering every header value again, because the values are write-only: they are kept encrypted and not shown after saving. Pointing the configuration at another endpoint URL clears them altogether, which keeps credentials from being sent somewhere new, and they need to be re-entered afterward. These headers, up to 16 and static, accompany each verdict request so the AI security server can authenticate who is calling. The control is named **Custom request headers**.